# AWS and Google Cloud Compared: Who Can Reach a Files API Workspace?

The Claude Files API is stable on four platforms: the Claude API, Claude Platform on AWS, Claude Models on Google Cloud (Anthropic managed), and Microsoft Foundry (hosted on Anthropic). Equal availability does not mean that workspace access is controlled the same way, and the difference matters to applications that serve several tenants.

**The baseline rule.** An uploaded file is open to its whole workspace. Any API key with access to that workspace can access it, whichever end user, conversation or session the upload came from. The workspace is therefore the isolation boundary for files, and a multitenant application should create one for each tenant to isolate that tenant's data from all others. The default ceiling is 1,000 workspaces per organization, and your account team is the contact if you need more.

**Where cloud IAM decides.** On two platforms, the cloud provider's IAM (its identity and access management system) controls who gets into a workspace.

| Platform | What IAM does |
| --- | --- |
| Claude Platform on AWS | A policy can name a workspace to grant or deny access to it. |
| Claude Models on Google Cloud (Anthropic managed) | A role applies to every workspace in the Google Cloud project. |

On AWS, a policy can thus single out one tenant's workspace. On Google Cloud, workspaces that share a project do not limit who can read, use or manage their resources, so ten tenant workspaces in one project are all covered by the same role. Review the access rules for cloud platforms before depending on workspaces for tenant separation on either one.